**We run more than one plant. Am I right that data passed between Claude for Manufacturing skills stays tagged with the plant it came from?**

You are right. Each handoff contract in the plugin, the defined shape that one skill emits and another consumes, carries the site it belongs to. Shift boundaries, vocabulary and capability are all scoped to a site. The contracts README warns that a payload which loses its site can be read against another plant's configuration. It identifies that as the exact failure that the `onboarding` skill's `reference/config-profile.md` file is structured to prevent, so site scope travels with the payload across every handoff.